**Q: I assumed the Claude 5.5 models were all covered by one family document, like Claude 4 was. What's the link?**

The 5.5 models are documented individually. Claude Haiku 5.5, Claude Sonnet 5.5 and Claude Opus 5.5 each have a system card of their own, meaning a detailed document about that one model:

- Claude Haiku 5.5: https://www.anthropic.com/document/claude-haiku-5-5-system-card
- Claude Sonnet 5.5: https://www.anthropic.com/document/claude-sonnet-5-5-system-card
- Claude Opus 5.5: https://www.anthropic.com/claude-opus-5-5-system-card

The URL patterns differ slightly. The Haiku and Sonnet cards sit under `/document/`, while the Opus 5.5 card sits directly under the site root. To read about all three models, open all three documents.